**We went through three setup tokens getting our Claude Enterprise MCP tunnel to install on Helm. Can they just sit there now that setup succeeded?**

They shouldn't. Once setup passes, finish whatever install or procedure it interrupted. Then have an Owner revoke each setup token you obtained for this install under **Setup tokens**, skipping any already revoked, and delete any `tunnel-setup` Secret on Helm.

You also need to check the tunnel's certificate authorities (CAs), and the timing varies. If setup added a CA, or the procedure you're following goes on to serve a new certificate, check after that certificate is served. Otherwise, check right away. A research preview tunnel follows these steps only on release 3.0.0 or later.